**Q: My users keep approving the same Bash command again and again, even in new sessions. How do I add a "don't ask again" choice with the TypeScript Agent SDK?**

Use the optional `suggestions` value that the Claude Agent SDK for TypeScript passes to your `canUseTool` permission callback. It is a `PermissionUpdate[]` of suggested updates so the user isn't prompted again for that tool. Return it in `updatedPermissions`:

```typescript
// Inside canUseTool, after the user picks "always allow"
return { behavior: "allow", updatedPermissions: options.suggestions };
```

Bash prompts can include a suggestion with the `localSettings` destination. Returning that one writes the rule to `.claude/settings.local.json`, so it persists across sessions. Skip the persistent choice when `options.suppressAlwaysAllowRule` is `true` (Agent SDK v0.3.268 or later).